A solar installer's quoting app asks Claude to run code that saves a yield chart. The Java developer scans the reply text for a file name with a regular expression, which leaves no id to work with.

File ids are in the tool result blocks of the non-beta response. In the Anthropic Java SDK, the first accessor to check on each content block is `bashCodeExecutionToolResult()`. Calling its result `r`, the path continues through these accessors in order:

```java
block.bashCodeExecutionToolResult()          // gives r
r.content().bashCodeExecutionResultBlock()   // then .content()
// each entry of that .content() has .fileId()
```

A second accessor matters too: the code should also check `block.codeExecutionToolResult()` rather than stopping at the bash result. All of this works on responses from `client.messages()`, with no beta endpoint involved.